`anthropic.TextBlock` is the Claude Go SDK variant that carries the JSON in a raw-schema structured outputs response. In Anthropic's example, the schema defines each property as `map[string]string{"type": "string"}` or the `"boolean"` equivalent, lists `"required"` as a `[]string`, and sets `"additionalProperties"` to `false`. A type switch over `message.Content` finds the block, and struct tags matching the schema keys receive the values.

```go
type ContactInfo struct {
	PlanInterest  string `json:"plan_interest"`
	DemoRequested bool   `json:"demo_requested"`
}

for _, block := range message.Content {
	switch variant := block.AsAny().(type) {
	case anthropic.TextBlock:
		var contact ContactInfo
		json.Unmarshal([]byte(variant.Text), &contact)
	}
}
```